**Catching file changes made by shell commands**

A file can change in a Claude Code session through a shell command rather than an edit, and a policy violation introduced that way can reach the branch unchecked. The remedy is to run the hook's policy script a second time, as a required check on every pull request, where it catches whatever arrived by another route. This second layer is needed whenever the hook is registered with `"matcher": "Edit|Write"`, because shell rewrites do not trigger that matcher.